`policy_attestations={"efs_edc_20261119": None}` is the argument that clears an end customer's zero data retention (ZDR) eligibility mark in Anthropic's Python SDK. Pass it to the beta user profile update once that customer's requests are no longer sent with ZDR, and only if they don't have Enterprise Frontier Safeguards through you. Replace the profile ID with your own.

```python
client = anthropic.Anthropic()

profile = client.beta.user_profiles.update(
    "uprof_011CZkZCu8hGbp5mYRQgUmz9",
    policy_attestations={"efs_edc_20261119": None},
    betas=["platform-efs-attestation-2026-11-05"],
)

print(profile.policy_attestations)
```

The printed result no longer includes `efs_edc_20261119`.